Auto mode, in the context of local tools for Claude Code cloud sessions, means that a cloud session runs commands on the user's computer without asking each time. Anthropic's Claude changelog entry from November 30, 2026 pairs this with a warning in these words: "Auto mode reduces permission prompts but doesn't guarantee safety." The local tools feature is in research preview and works while the Claude desktop app is open and connected.